A freelance developer has been asked to automate a client's online conference and wants a list of calls that she can trust, without wondering whether someone typed the paths from memory. The partner-built Zoom plugin for Claude, in Anthropic's knowledge-work-plugins GitHub repository, includes such a list at `skills/rest-api/references/events.md`. The file describes itself as the authoritative endpoint inventory for the Zoom Events API, and it mirrors the official Zoom API Hub OpenAPI document for that product area:

```
https://developers.zoom.us/api-hub/events/methods/endpoints.json
```

The methods and paths in the file are generated from the `paths` object of that Zoom API Hub document, which is why they follow Zoom's official definitions. She can scan the tables in `events.md`, where each row gives a method, an endpoint, a summary and an operation ID, and open the JSON document when she wants the original.